**Listing a Rust MCP server from crates.io**

A Rust author who distributes a Model Context Protocol (MCP) server as a Cargo package needs it on `https://crates.io`, because the official crates.io registry is the sole Cargo source that the MCP Registry supports at this time. The MCP Registry has preview status. For a crate named `widget-mcp` at version `0.3.0` using the `stdio` transport, the entry in `server.json` sets `registryType` to `cargo`:

```json
{"registryType": "cargo", "identifier": "widget-mcp", "version": "0.3.0", "transport": {"type": "stdio"}}
```